**I'm building a lookup table of friendly labels for Claude's compliance feed. What should I write for the Claude Science "auto review" and "saved work import" types?**

Use these two descriptions:

- `claude_science_auto_review_enabled` records a change to the organization setting that lets members turn on Claude Science auto-review.
- `claude_science_saved_work_import_enabled` records a change to the organization setting that lets members add Claude Science app work saved on their computer to Claude.

Each describes a change to what the organization permits, so word the labels as setting changes rather than as a member running a review or importing work. Both are entry types in the `updates` array of a `ClaudeOrganizationSettingsUpdated` activity from `GET /v1/compliance/activities` in the Compliance API, and both have optional boolean-or-null `current_value` and `previous_value` fields.